How does a request from Anthropic get to a proxy inside your network? In a Claude Enterprise MCP tunnel, this second hop passes across Anthropic's content delivery network (CDN) and then travels over a connection that the tunnel client made outbound, using TLS. Only a client that presents a valid credential can receive the tunnel's requests that way. The credential is called a connect token, and anyone holding a stolen one can divert requests to their own client without being able to read them.